**Q: How does the template in Anthropic's clinical-trial-protocol skill fit device effects into "unanticipated problems"?**

Additional example text for device protocols in `FDA-Clinical-Protocol-Template.md` (anthropics/healthcare repository) says the definition could include an unanticipated adverse device effect, citing 21 CFR 812.3(s). That means any serious adverse effect on health or safety, or any life-threatening problem or death, caused by or associated with a device. The condition is that it was not previously identified in nature, severity or degree of incidence in the investigational plan or application, including a supplementary plan or application. The term also covers any other unanticipated serious problem associated with a device that relates to the rights, safety or welfare of subjects.